**I switched on US-only inference for our Enterprise organization. That means our data is now stored in the US, right?**

That doesn't follow from this setting. US-only inference doesn't control data storage. Inference is the model processing that happens while Claude generates a response, and the setting, offered on usage-based Claude Enterprise plans, keeps that processing on servers located in the United States.

Where your organization's data is stored is a separate matter from where inference runs. The toggle tells you where Claude's models process requests, and it tells you nothing about storage location. It likewise has no effect on where connected third-party services, such as Slack or Google Drive, process data.